Developers who write Lua and want intelligent code assistance inside Claude Code can get it by connecting Claude Code to the Lua Language Server, which supplies features such as code completion and type checking. The plugin that performs this integration is called Lua LSP. Its listing appears in the Claude marketplace, at the address claude.com/marketplace/plugins/lua-lsp.